# Design Note: Signing MCP Registry Logins with a Google KMS Key

**Goal.** Authenticate to the official MCP Registry (in preview) through DNS authentication, a domain-based method built on a TXT record that holds a public key, using an Ed25519 key in Google KMS.

**Setup.**

```bash
MY_DOMAIN="example.com"
MY_PROJECT="myproject"
MY_KEYRING="mykeyring"
MY_KEY_NAME="mykey"

gcloud auth login
gcloud config set project "${MY_PROJECT}"
gcloud kms keyrings create "${MY_KEYRING}" --location global
gcloud kms keys create "${MY_KEY_NAME}" --default-algorithm=ec-sign-ed25519 --purpose=asymmetric-signing --keyring="${MY_KEYRING}" --location=global
gcloud auth application-default login
```

The design has two Google logins. `gcloud auth login` signs in the gcloud CLI, and `gcloud auth application-default login` turns on Application Default Credentials so that `mcp-publisher`, the publisher tool, can sign.

**Obtaining the record.** A login attempt made before the record exists reveals the public key:

```bash
mcp-publisher login dns google-kms --domain="${MY_DOMAIN}" --resource="projects/${MY_PROJECT}/locations/global/keyRings/${MY_KEYRING}/cryptoKeys/${MY_KEY_NAME}/cryptoKeyVersions/1"
```

Its output includes an "Expected proof record" to copy, shaped like this:

```text
${MY_DOMAIN}. IN TXT "v=MCPv1; k=ed25519; p=${PUBLIC_KEY}"
```

Once that record has been added and has propagated, which may take several minutes, the same command performs the real login.

**Placement.** The record lives at the domain apex, `example.com`, as SPF records do. DKIM-style selectors such as `_mcp-registry.example.com` or `_mcp-auth.example.com` are ruled out, because the registry does not look there and the only signal is a generic signature error.

**Rotation.** Every key change includes deleting the previous TXT record from the apex. A leftover record is tried first and makes verification fail.